`['type' => 'enabled', 'budgetTokens' => N]` is the fixed-budget form of the `thinking:` argument in the Anthropic PHP SDK, where N is a token budget for extended thinking. It is removed on Fable 5/5.1/5.2, Mythos 5/5.1/5.2, Opus 4.7+ and Sonnet 5+, and sending it to those models returns a 400. On Opus 4.6 and Sonnet 4.6 it is deprecated. The replacement on all of these models is adaptive thinking, in which Claude chooses when and how much to think:

```php
thinking: ['type' => 'adaptive'],
```